Lena maintains an intake service that rejects any visit record arriving without a patient link or start and end times. An integration partner complains that valid records are bouncing, and she wants to know who is right.

According to the fhir-developer skill in Anthropic's Claude for Healthcare plugin, her validation is too strict. The skill warns that making `subject` or `period` required on a FHIR Encounter is a common mistake. Both fields have cardinality 0..1, which means they are optional. Only `status` and `class` are required on an Encounter in FHIR R4.

The skill's general rule is to treat a field as required only when its cardinality starts with "1", as in `1..1` or `1..*`. Lena drops the checks on `subject` and `period` and keeps returning `422 Unprocessable Entity` when `status` or `class` is missing.